`client.getChatClient()` returns the ChatClient in the Zoom Video SDK for Web, the object an app uses to send messages, read chat history and check chat privileges. According to the chat guide in the partner-built Zoom plugin (anthropics/knowledge-work-plugins), the method only works after `join()`, so an app has to join the session before requesting the ChatClient.

```javascript
// Get chat client after joining session
const chatClient = client.getChatClient();
```